The `provider` line on a resource tells Anthropic's Terraform provider which block to use; a resource without one falls to the default, unaliased block. When Claude API organization access sits in an aliased block, every organization resource and data source needs that line. Here the `admin` profile comes from `ant auth login --profile admin --scope org:admin`:

```hcl
provider "anthropic" {
  alias           = "admin"
  organization_id = var.organization_id
  profile         = "admin"
}

resource "anthropic_workspace" "research" {
  provider = anthropic.admin
  name     = "research"
}
```